`agent_proxy_hook_failed` is a log line of Claude Code's self-hosted Agent Proxy. Seen together with requests answered 503, it means the proxy's request hook failed. The line's `reason` field says how, with one of these values: `start`, `exit`, `response`, `timeout`, `busy`, `body`, `body_timeout`, `files`, or `canceled`. To investigate, test the hook by running it on a sample request.